A consultant preparing a client workshop wants to know which jobs suit an AI agent that runs for hours. Anthropic's answer, given when it announced Claude Managed Agents for Amazon Bedrock, is that Claude Managed Agents is "ideal for long-running complex work that spans many systems."

It offered three hypothetical examples. A manufacturer could build an agent to move a decades-old system to a modern language while its engineers review the changes. A financial services firm could have an agent test controls ahead of an audit and report what needs fixing. A software company could build agents into its own product, such as a project management tool where an agent drafts a campaign brief from a project's tasks and files, then returns it for review. The consultant should present these as possibilities Anthropic described, not as customer results.